On the 18th of the month, a travel agency's monitoring script announced that a heavy Claude user had spent nothing, and it cleared her "nearly out of budget" flag. On another run it crashed while converting a spend figure to an integer.

Both symptoms trace to `period_to_date_spend` in the Spend Limits API for Claude Enterprise organizations. The field is the member's spend accrued since the start of the current `period`, the recurring window after which spend resets. It is a string in minor units of the billing currency (cents for USD) and might include a fractional part, such as `"41280.125"`, so it needs decimal parsing.

The field might also read `"0"` when the spend reading is temporarily unavailable. It is informational, not transactional. The script can display the number, but a lone `"0"` is not proof that the member spent nothing.